# Thread events on the primary stream

In Claude Managed Agents (beta, header `managed-agents-2026-04-01`), the session-level event stream at `/v1/sessions/{session_id}/events/stream` is called the primary thread. In a multiagent session, where each agent has its own session thread, this stream carries two families of thread events.

The first family traces a thread's lifecycle. `session.thread_created` announces a new thread and gives its `session_thread_id` and `agent_name`. `session.thread_status_running` marks the start of activity. `session.thread_status_idle` says that the thread's agent is awaiting input, with a `stop_reason` that explains why it stopped. `session.thread_status_terminated` is final: the thread takes no more input, for example because it was archived or met an unrecoverable error.

The second family records messages between threads. Their names are relative to the stream on which you read them. `agent.thread_message_received` means that another thread sent a message to this one, and `agent.thread_message_sent` means that this thread was the sender. On the primary thread, therefore, a received event is a report or question from a subagent, with `from_session_thread_id`, `from_agent_name` and `content`. A sent event is a task or follow-up from the primary thread's agent to a subagent, with `to_session_thread_id`, `to_agent_name` and `content`. Seen from the child's own stream, the delegated task is an `agent.thread_message_received` event.

Advisor consultations reuse both families. They appear under the reserved name `anthropic.advisor`, which is the `agent_name` on lifecycle events and the `from_agent_name` when the advice is delivered. An advisor thread terminates when its consultation ends, so a terminated event for it does not by itself indicate a failure.